**Q: We're building an account-level Zoom app. I figured any employee could click through and authorize it. Is that so?**

It isn't. The zoom-oauth skill in the Zoom plugin (anthropics/knowledge-work-plugins) separates Zoom apps into two types by who can authorize them and what access results. An account-level app must be authorized by a user with admin permissions, and it receives account-wide access through admin scopes. A user-level app is the type that any individual user can authorize, and its access is scoped to that user alone. An employee without admin permissions can therefore authorize a user-level app for themselves, but your account-level app needs someone who has those permissions.